**Keeping quick lookups moving during a slow job**

In a coding assistant for a monorepo, the test suite takes minutes, and the whole conversation freezes until it finishes. Even listing the packages has to queue behind it.

Async tools on the Claude Messages API remove that freeze on models that support them. When Claude calls the slow tool, `run_tests`, the loop starts the work in the background and immediately answers with a running result, shown here in Python:

```python
{
    "type": "tool_result",
    "tool_use_id": tool_use_id,
    "content": f"Started the tests of {package}. They are still running.",
    "status": "running",
}
```

A call to the quick tool, `list_packages`, gets a final result right away, even while tests are still running:

```python
{"type": "tool_result", "tool_use_id": call.id, "content": "api, web"}
```

The test summary goes to Claude later as a late result. The SDK's tool runner doesn't support async tools, so the loop calls the API directly.